An auction house drafts lot descriptions with Claude. Its developer timed one setting for model work on a quiet morning and another in the afternoon, found a gap, and isn't sure whether to trust it.

The setting is effort, which controls how many tokens the model spends. The way to compare effort levels on the Claude API is a sweep on an eval: run the same set of lot-description tasks at each level that the model accepts and score the results. For timing in seconds, the order of the runs matters, since seconds depend on traffic load, time of day and the network as well as on the model and workload. Finishing all of one level before starting the next mixes those conditions into the comparison. Interleave the levels in time instead, alternating between them through the run.